**Q: When Claude customizes a plugin and needs to find, say, a project tracker or a chat app, how does it know what words to search for?**

The MCP reference of the cowork-plugin-customizer skill, in Anthropic's anthropics/knowledge-work-plugins repository, has a table that maps tool categories to keywords for `search_mcp_registry`, the tool that searches the MCP directory. Four of its rows are:

| Category | Keywords |
|---|---|
| `project-management` | `["asana", "jira", "linear", "monday", "tasks"]` |
| `software-coding` | `["github", "gitlab", "bitbucket", "code"]` |
| `chat` | `["slack", "teams", "discord"]` |
| `documents` | `["google docs", "notion", "confluence"]` |

A project tracker is therefore searched for with asana, jira, linear, monday and tasks, while a chat app is searched for with slack, teams and discord.